Arjun, a front-end developer, wants Claude Code to look at a misaligned button, so he captures his entire ultrawide desktop and pastes it in. Claude Code answers with one of these errors:

```text
Image was too large. Double press esc to go back and try again with a smaller image.
API Error: 400 ... image dimensions exceed max allowed size
```

Either line means a pasted or attached image exceeds the API's size or dimension limits. Arjun presses Esc twice to go back, as the first message suggests, and then supplies something smaller. He can resize the image before pasting it, or take a tighter screenshot of just the region around the button instead of the full screen. If the same error keeps returning afterward, he should update Claude Code.